**Q: Experienced with templating, new to Claude evals. I escape body text on my custom hillclimb page, but tooltips in `title="..."` go in as they are. Problem?**

Yes: attributes need escaping just as text does. A page you add beside the hillclimb's `report.html` should come from a script that sends every value through one escape function, which is how `build-report-lite.mjs` does it. Use that same function in both positions:

```js
const esc = v => String(v)
  .replace(/&/g, "&amp;").replace(/</g, "&lt;").replace(/>/g, "&gt;")
  .replace(/"/g, "&quot;").replace(/'/g, "&#39;");

const cell = `<td title="${esc(note)}">${esc(caseId)}</td>`;
```

Without it, a quote character in a tag or a case's text would end the attribute early. Anything read from disk, including ids, tags and model output, goes through the function.